**Is `example.com/blog?lang=en` OK as a domain entry for Claude Managed Agents web tools?**

No, the `?` makes it invalid. In Managed Agents (beta header `managed-agents-2026-04-01`), a `web_search` domain can carry a path suffix such as `example.com/blog`, but the path cannot contain spaces, `?`, `#`, or any of the characters `$ , | ^ !`. A `web_fetch` domain cannot carry a path at all.

This Python entry has a valid path suffix:

```python
{"name": "web_search", "allowed_domains": ["example.com/blog"]}
```

Prefer plain hostnames like `example.com` even for `web_search`. The search provider matches path suffixes as URL patterns rather than as strict host rules.